**Q: Who actually gets `claude-mythos-5-1`? Can any developer just call it?**

It was released for a specific group. Anthropic launched Claude Mythos 5.1, whose model ID is `claude-mythos-5-1`, on September 1, 2026 for Project Glasswing participants.

Participants should also note its retention terms. Claude Mythos 5.1 requires 30-day data retention, and using it under zero data retention takes express authorization from Anthropic.

If you aren't part of Project Glasswing, look at Claude Fable 5.1 (`claude-fable-5-1`), which launched the same day on the Claude API and several cloud platforms with the same context window, output limit, price, and retention requirement.